**One accumulator per connection**

An accumulator is the client-side buffer that assembles preview deltas, the partial text a Claude Managed Agents (beta) stream delivers after an `event_deltas[]` opt-in. The rule is one accumulator for each connection. A client previewing the session-level stream and two subagent thread streams has three connections and keeps three accumulators. Each thread stream's read loop also needs an exit, which is the arrival of `session.thread_status_idle`. When draining a thread stream, check that event's `stop_reason` as for the session-level idle event.